To see only the remote sessions (Cowork sessions in Anthropic-managed cloud environments) created within a time window, give the Compliance API a lower bound, an upper bound or both, written in RFC 3339 format. Each bound comes in an inclusive and an exclusive form. On `GET /v1/compliance/apps/sessions/remote`, the lower bound is `created_at.gte` when the given moment counts and `created_at.gt` when it does not, while the upper bound is the inclusive `created_at.lte` or the exclusive `created_at.lt`.